**Implementing `javascript_exec` for Claude's browser use tool. What do I send back, and which guardrails come with it?**

Run the call's `text` in the page context and return the value of its last expression as text. The input is an expression, so don't wait for a `return` statement.

This member of `browser_toolset_20260801` is disabled by default, and the code runs with everything the page itself can reach: cookies, storage and same-origin requests. Four precautions follow. Enable it only in sessions that hold no credentials. Leave your domain allowlist in force. Handle the returned value as untrusted input. Keep a log of the code that Claude emits.